**Retrospective: our first AWS account link with Anthropic**

Our team linked an AWS account to our Anthropic organization through the Verification Portal. These notes record what we did and what we would repeat.

**Starting the link.** Dana opened https://portal.anthropic.com/linked-accounts, clicked **Link account**, chose AWS, typed the 12-digit account ID and clicked **Next**. AWS adds one question, **Which kind of AWS account is this?**, which she answered. The portal then displayed the setup for that account.

**Handing off.** Dana isn't an AWS admin, so Ravi had to run the setup. She didn't see commands to forward at first. For AWS they appear after clicking **Or use the AWS CLI**, and she sent those to Ravi.

**A change we talked ourselves out of.** Ravi's templates prefix every role name with a team code, and he proposed doing the same for the `AnthropicVerification` role. We dropped the idea because verification looks for precisely the setup the portal shows. He ran the commands unmodified, in the account whose ID Dana had entered.

**The browser surprise.** Once Ravi reported that the setup had finished, Dana clicked **I've granted access** and left for the day. The next morning she looked for the attempt on her home computer and it wasn't there. The portal does save an attempt after that click, but the saved attempt lives only in the browser where it was made. She continued from her office browser.

**For next time:**
- Collect the account ID before opening the portal.
- Forward the portal's commands without edits.
- Finish the link in the browser that started it.